Delegating coding tasks straight from the terminal is the purpose of Claude Code, Anthropic's command line tool for developers. One Indian fintech company tested and implemented it only after an earlier success: using the Claude API to help automate parts of its design automation suite. That sequence, API first and Claude Code afterward, describes CRED, as recounted in Anthropic's customer story on the company.